An architect's assistant works through a building-code review over dozens of turns on a model with preserved thinking, where each replayed `thinking` block is checked against the conversation that came before it. Its toolset shifts as the review moves from zoning to fire safety, and the developer wants the earlier reasoning to stay usable.

Tool changes by value, the Claude API beta `inline-tools-2026-09-15`, fit because they only append. `tools` stays as first sent, and each change is a new `role: "system"` message: a `tool_addition` with a full definition to add or redefine a tool, or a `tool_removal` by reference to withdraw one. Nothing already sent moves, so earlier thinking keeps verifying.

The protection ends if the history is altered. Fixing a typo in a definition message already sent, or deleting it, counts as an edit like any other. Append a corrected definition instead.